Letting Claude operate a computer from screen images is called computer use, and Claude Opus 4.8 offers two routes to it. One is the tool version named `computer_20251124`. The other is the toolset named `computer_toolset_20260801`. Tasks inside webpages have their own tool on the same model, the browser use tool, whose identifier `browser_toolset_20260801` is separate from both computer use identifiers.